A proposal sent to a customer and a call sheet read once in chat are handled by different rules in Anthropic's Small Business plugin. Material that is read and acted on within the conversation, dashboards included, is delivered according to `shared/artifact-style.md`. Documents that travel outside the conversation, like proposals, job posts and hiring packets, need a decision about their format, and that decision applies across the whole plugin. The file that governs it is `small-business/shared/document-format.md` in the anthropics/knowledge-work-plugins repository on GitHub.